While you track down the code that edits earlier turns, requests to Claude Fable 5.2 or Claude Mythos 5.2 can keep succeeding instead of failing the prefix check with a 400 error. The price is that mismatched thinking blocks are removed, which can increase output tokens, so this is a stopgap. Each removed block appears in the response's top-level `input_transformations` array. To opt in to this beta behavior, send the `thinking-binding-controls-2026-08-01` beta header and give `thinking.block_binding.prefix_mismatch_behavior` the value `"drop_block"`:

```json
{
  "thinking": {
    "block_binding": { "prefix_mismatch_behavior": "drop_block" }
  }
}
```